**I've always controlled reasoning with `maxThinkingTokens` in the TypeScript Agent SDK. Is that still the way?**

That option is deprecated. Use `ThinkingConfig`, which controls Claude's thinking and takes precedence over `maxThinkingTokens`. It has three forms:

```typescript
type ThinkingDisplay = "summarized" | "omitted";

type ThinkingConfig =
 | { type: "adaptive"; display?: ThinkingDisplay }
 | { type: "enabled"; budgetTokens?: number; display?: ThinkingDisplay }
 | { type: "disabled" };
```

With `adaptive`, available on Opus 4.6 and later, the model determines when to reason and how much. The `enabled` form gives a fixed thinking token budget through the optional `budgetTokens` number. Choosing `disabled` turns thinking off, but only where the model and provider allow that, so it isn't guaranteed everywhere. The first two forms also accept the optional `display` field.